**Q: I heard the claude-api skill is showing up outside Claude Code now. Which tools picked it up?**

Four tools were named in Anthropic's announcement: CodeRabbit, JetBrains, Resolve AI, and Warp. Anthropic said each of them was bundling the claude-api skill, meaning the skill ships inside the tool itself. The skill is a package of Claude API know-how that Claude uses when it writes or reviews code that calls the API. The stated purpose of the bundling was to give developers production-ready Claude API code wherever they build, inside the tools they already use for their work.